Upgrade Opportunities, Phase 2 of the Adversity Response Planning skill in Anthropic's Bio-Research plugin, applies to each failure mode rated high in likelihood or high in impact. It poses two questions. The first is how the researcher could fix the problem and also make the project better, going beyond "Get it working". The second is what skill solving the problem would develop, whether computational, technical or conceptual.